Hand-rolled guardrails should give way to built-in controls, in the view of the launch-your-agent skill's design notes in cma-primitives.md. Permissions are handled by `always_ask` policies, network access by a `limited` allowlist, and memory access by a `read_only` setting. Looping is bounded by `max_iterations`, while cost is held by a `budget` on each session and by a spend limit on the workspace. Together these make up the native safety rails of Claude Managed Agents.